Status `403` in the Claude Enterprise Plugins API has several causes, such as a key that lacks the required scope. One cause is the origin of the call: a sandbox where Claude runs code, with restricted network access. Move the call so that it is made outside that sandbox. To recognize this case, look for `sandbox_egress_restricted` in `error.details.error_code`.